**Q: I'm building an internal dashboard and want to see which plugins people in our organization actually install and use. Does the Claude API have an endpoint for that, or would I only get install numbers?**

The Claude API has one, and it covers more than installs. Get Plugin Usage, part of the organization analytics API, reports both install usage and invocation usage (calls to the plugin), broken out per plugin. You call it with a GET request:

```
GET /v1/organizations/analytics/plugins
```

The figures it returns are for a given day, and the results are paginated, so they can arrive across several pages instead of in one response.